**Q: I've been through plenty of design handoffs where engineers redo the whole mockup in code. I assume Wonder ends the same way once a design is approved?**

Wonder's listing in the Claude marketplace says otherwise. It describes a workflow with three steps: you bring your product context onto the canvas, you explore and refine the UI (user interface) there, and you move approved designs back into production "without rebuilding them." That last phrase is Wonder's own claim, and it addresses the rebuild step you describe. The listing also states that every design on the canvas is real code and that Wonder is built on real HTML and CSS, and it presents the canvas as something Claude can read and write to.